**When the stored floor layout is absent or incomplete**

The claude-for-manufacturing plugin lets a plant manager hand over a floor plan once. What is read from the drawing is saved in the plant profile as a `### Floor layout - <site>` section, and the `daily-production-report` skill reads it at step 9a on later runs to draw the floor view, which places each machine's figures where the machine sits. The floor layout contract, version 2, fixes what that skill does when parts of the layout are absent.

The broadest case is a profile with no floor layout in it. The report omits the floor view and prints a single line in its place: "No floor layout is on file. Attach a floor plan (PDF or image) to set one up." The remainder of the report comes out unchanged.

A layout can also be present without its `Layout version` or `Contract version` header line. The skill then reads it as version 1 and fills in two defaults. Machine rows that lack a `Read` column, the mark for how legible a label was, count as `clear`. Rows that lack a `Status` column count as `proposed`. Only `confirmed` rows draw figures, so those machines show none until they are confirmed again.

The third case concerns `Confirmed by`, the header that holds the name or role the person typed, plus the date. With no value there, every machine row is treated as `proposed`. The floor view shows outlines only and states that the layout needs confirming.